**Getting organization names, IDs, and types from the shell**

A record like this one gives an organization's identifier, name, creation time, and kind:

```json
{
  "uuid": "5a1b2c3d-4e5f-6789-abcd-ef0123456789",
  "name": "Acme API",
  "created_at": "2025-07-15T14:30:00Z",
  "organization_type": "claude_platform"
}
```

Such records fill the `data` array, next to `has_more` and `next_page`, when this cURL command runs with a Compliance Access Key scoped to `read:compliance_org_data`:

```bash
curl --fail-with-body -sS \
  "https://api.anthropic.com/v1/compliance/organizations" \
  -H "x-api-key: $ANTHROPIC_COMPLIANCE_ACCESS_KEY" \
  -H "anthropic-version: 2026-10-21"
```

The command calls List organizations, an endpoint of the Claude Compliance API.